**On call tonight. Claude in Microsoft Foundry: `401 Unauthorized`. Quick checklist?**

Treat it as a credential problem, the same as `Invalid API key`, and check whichever credential the service sends.

1. **API key:** Verify that it is correct. In the Foundry portal, go to **Build** > **Models**, open the deployment, and compare against the key on its **Details** tab.
2. **Microsoft Entra ID access token:** Confirm that it is valid and has not expired. These tokens typically expire after 1 hour, so an old one needs replacing. The token travels in the `Authorization: Bearer {TOKEN}` header.

A `403 Forbidden` is a separate case, where the Azure account might lack the necessary permissions.